**I've always treated my Claude usage credits as permanent. Does the balance really last forever?**

It depends on the purchase date. Usage credits, the pay-as-you-go balance for Pro, Max, and Ultra subscribers, don't expire if you bought them before December 7, 2026. Credits purchased on or after December 7, 2026 generally expire 12 months after the date of purchase. That rule covers one-time purchases, usage bundles, and auto-reload purchases alike. When credits expire, whatever is unused gets removed from your balance. Some countries may have different expiration dates, and the Consumer Credit Terms give more information on that.